An app that embeds a Zoom meeting needs a way to start listening for meeting events and a way to stop. With Zoom's Component View (`ZoomMtgEmbedded`), listening begins when an event name and a callback are passed to `client.on`, and it ends when the name and callback are passed to `client.off`. The Zoom plugin in anthropics/knowledge-work-plugins writes the general forms as `client.on('event-name', callback)` and `client.off('event-name', callback)`. With a real event name, the pair looks like this:

```javascript
client.on('connection-change', callback);
client.off('connection-change', callback);
```